**I write most of my drafts in Markdown and I'd love to stop exporting them by hand. Can the Lumin extension for Claude make PDFs, and can it get my files into Lumin too?**

It can do both, with one tool for each job. `lumin_markdown2pdf` converts Markdown into PDF, and Lumin's Claude marketplace listing says the conversion produces high-quality PDFs in seconds. That statement about quality and speed is the listing's own. The second tool, `upload_file_to_lumin`, uploads documents to Lumin on demand. These two are the extension's document tools, and they sit among seven tools in total, the others covering signature requests, user profiles and workspaces.